A Model Context Protocol (MCP) client that wants to use a server's prompt templates first learns which ones exist and then fetches the one it needs. Under version 2026-07-28 of the specification, the first step is called discovery and yields a list of prompts through the method `prompts/list`. The second step, usage, yields the prompt's content through the method `prompts/get`, shown here for a prompt named `code_review`:

```json
{
  "jsonrpc": "2.0",
  "id": 2,
  "method": "prompts/get",
  "params": {
    "name": "code_review",
    "arguments": {
      "code": "def hello():\n    print('world')"
    }
  }
}
```

The required `_meta` fields, which all requests MUST carry, are omitted above to keep the example short.